**Q: I've quoted machined parts for years and wouldn't take tolerances from nominal geometry. Am I right that rfq-to-quote leaves them blank when all it has is a STEP file?**

You are right. On Path C1 of the rfq-to-quote skill in Claude for Manufacturing, which covers a 3D file with no drawing, no tolerances are read from the STEP file. Every feature's `tolerance` is null and its `reading_basis` is `unreadable_flagged`.

The gap is recorded on `unreadables`: *"no tolerance in the STEP file; ask the customer for the drawing or a tolerance spec."* That question goes back to the customer through intake. Tolerances are never taken from the model's nominal geometry or from what is typical.